**Settings change or rights request at Anthropic**

Two different needs lead to two different places in Anthropic's guidance for consumer products such as Claude Free, Pro and Max. A Claude user looking to change model improvement privacy settings should follow the instructions written for those settings. Someone whose concern is personal data that may sit in the material behind the development and training of Anthropic's AI models, for instance data gathered from public websites, is asking about something else. The route for that second concern is a privacy rights request relating to Anthropic's training data.